**Which SDK languages got Anthropic's Admin API, and when?**

Seven of them, plus the command line. Anthropic announced on Aug 26, 2026 that the Admin API was available in the ant CLI and in its Python, TypeScript, C#, Go, Java, PHP, and Ruby SDKs. The Admin API is the interface for managing an organization, including its members, workspaces, and API keys. The changelog entry was labeled Beta and listed the account type as API, so the release was a beta for API accounts. Its headline read "Manage your organization from the ant CLI or any SDK."